**Q: I've been told the DPA review in Claude for Legal works out controller versus processor on its own. True? And is there a DSAR command?**

That's true. `/privacy-legal:dpa-review`, from the privacy-legal plugin in Anthropic's Claude for Legal repository, reviews a DPA (data processing agreement) and auto-detects controller versus processor.

A DSAR (data subject access request) has its own command as well. `/privacy-legal:dsar-response` walks through the request in three steps, which are verify, locate and assess, and drafts the response.

```
/privacy-legal:dpa-review
/privacy-legal:dsar-response
```

As with all Claude for Legal output, the review and the drafted response go to a lawyer for review and verification before anything is sent or relied on.